**Which Google credentials local tools use**

Suppose a user has signed in with Google inside Claude Desktop on 3P, and a command in a Code session calls Google Cloud. That command relies on the user's own `gcloud` credentials, if any exist, not on the app's sign-in. The same is true for hooks and MCP servers running on the device. With in-app Google sign-in for Google Cloud's Agent Platform (formerly Vertex AI), the app creates no credentials file (releases older than 5.1231.0 did) and sets no value for `GOOGLE_APPLICATION_CREDENTIALS`.